**`create_a_whiteboard_for_meeting_summary` and `create_a_whiteboard_for_strategy_analysis`**

`create_a_whiteboard_for_meeting_summary` generates a whiteboard from meeting-summary style input, while `create_a_whiteboard_for_strategy_analysis` generates a whiteboard for strategy-analysis content. Both are tools on Zoom Whiteboard MCP, Zoom's MCP (Model Context Protocol) server for whiteboards. They appear in the tools reference of the Zoom plugin, a partner-built Claude plugin in Anthropic's knowledge-work-plugins repository, whose guide says to validate their request schema before use.